**Q: Besides non-competes and auto-renewal, what other SaaS clauses does the claude-for-legal review say can fare differently from one jurisdiction to another?**

The jurisdiction delta check in the saas-msa-review skill, which compares a contract's governing law with the team's playbook, lists three more. On liability exclusions, it says that EU and UK unfair contract terms rules (UCTA 1977, Consumer Rights Act 2015) constrain consumer exclusions, and that some US states limit excluding gross negligence or willful misconduct. On indemnification, some states void it for the indemnitee's own negligence. On confidentiality term, some jurisdictions limit "perpetual" confidentiality to a reasonable period. Each of these items is tagged `[jurisdiction — verify]`.